Whether an AI vendor may train or improve models on API inputs is a question to answer from the agreement itself. The reason given is historical variation: permitted by default at some vendors, prohibited at others, and changed over time at many. This reasoning appears in the `vendor-ai-review` skill in Anthropic's claude-for-legal GitHub repository, which instructs Claude to read the specific contract before treating any vendor's present position as known.